**Keeping the two streams of the Anthropic TypeScript SDK in step**

A streaming fix in `@anthropic-ai/sdk` has two places to go, because the SDK keeps parallel accumulators, and changing only one is among the common mistakes named in its CLAUDE.md. Losing a newly added `message_delta` field is on that list too. Errors from a stream have a single permitted reporting path, `#handleError`. The pair of classes these rules concern is `MessageStream` and `BetaMessageStream`.